# Choosing a `credentialKind` for a plugin marketplace in Claude Desktop on 3P

A plugin marketplace is a catalog file, `marketplace.json`, that lists Claude plugins. Each entry in `allowedPluginMarketplaces` has a `credentialKind` that tells Claude Desktop on 3P how to authenticate when it fetches that catalog. Pick the value from how your host grants access.

**The host is open and needs no sign-in.** Keep the default, `"anonymous"`. No credential is sent.

**Every user can read the marketplace through their own account.** Choose `"userGit"`. Claude Desktop takes the credential from the user's git credential helper, and for a `url` source it sends that credential as HTTP Basic.

**A script of yours supplies the token.** Choose `"credentialHelper"`, and Claude Desktop sends what the script prints. If a `url` marketplace needs several headers, the helper can print a flat JSON object such as `{"Authorization": "Bearer …", "X-Tenant": "acme"}`, and every header in it goes out on each request to that marketplace. That form is for `url` sources only, and the `{"token": …}` object of an inference credential helper doesn't work here.

**Your inference gateway or bootstrap server hosts a `url` marketplace.** Choose `"inferenceCredential"` to make it private to signed-in members with no separate credential. A gateway receives the `Authorization` bearer used for inference; an API key sent as `x-api-key` doesn't work. A bootstrap server receives the bootstrap sign-in token or your `bootstrapHeaders` and `bootstrapHeadersHelper` headers. Other origins get no credential under this value. When there is nothing to send, no request is made and the diagnostic report gives the reason.

Whichever value you choose, the fetch happens on the host operating system, outside the sandbox VM. The credential serves that fetch alone and never reaches the VM or the model. Devices need a network route to the marketplace's host, but you don't add that host to `allowedEgressHosts`.